**Impossible requests and multi-stage pipelines**

A founder who describes a pipeline of many jobs has the whole of it captured, with stage one built today and the remainder filed under Next directions, the list of deferred work. One who asks for sub-second real-time reaction or live phone calls gets an honest answer and the closest feasible alternative. An interface over the agent and gated write-actions are possible and must not be presented as limits. All of this follows one open follow-up question, under the Q1 rules of the launch-your-agent skill for Claude Managed Agents.